`allowFrom`, at the top level of the iMessage plugin's `access.json`, is an array of handle addresses that are allowed to reach the Claude Code assistant. A handle address is how iMessage identifies a sender: either a phone number in `+country` format or an Apple ID email. Both forms can appear in the same array.

```jsonc
"allowFrom": ["+15551234567", "friend@icloud.com"],
```